**Telling the builders about a missed detail**

Office manager Beatriz keeps a private list of things Claude gets wrong in Slack, such as a channel summary that left out an important pinned discussion. She has no idea where to send it.

Claude Tag, which is Claude working in Slack, has a command for this:

```text
@Claude !feedback
```

It opens a form in Slack for sending feedback on Claude Tag to the team that builds it, along with a note on what the report includes. Beatriz can add words after the command, and Claude carries them into the form as a starting draft:

```text
@Claude !feedback the channel summary skipped the pinned thread
```

She can still edit that draft before submitting. Available commands can differ by workspace, and `@Claude !help` lists them. `!feedback` doesn't work in a Slack Connect channel, one shared with another company.